**`vault_uri` format for an Azure CMEK**

`vault_uri` is the address of the Azure Key Vault that holds a customer-managed encryption key (CMEK), and it takes the form `https://<your-vault-name>.vault.azure.net/`. Its companion field `tenant_id` carries the tenant ID of that vault. Both belong in `provider_config` with `"type": "azure"` when the key is added as an external key through the Claude Platform Admin API. A Python SDK call looks like this:

```python
external_key = client.organization.external_keys.create(
    display_name="<friendly-name>",
    geo="us",
    provider_config={
        "type": "azure",
        "vault_uri": "https://<your-vault-name>.vault.azure.net/",
        "key_name": "<your-key-name>",
        "tenant_id": "<your-tenant-id>",
    },
)
```